**What if the new model can't take a setting you resend?**

Moving a Claude Managed Agents (beta) agent to a new model means resending the `model` settings you want to keep, such as `speed` set to `"fast"` or an `effort` level. The new model may not support one of them. In that case the setting isn't quietly dropped and the update isn't applied, so the agent's configuration stays unchanged. The API signals the unsupported setting by returning a 400 error.